On a cost-tuning checklist for a warehouse robotics simulator, one item stayed open: make repeated check-ins with the second model reuse earlier prompt content. The engineer remembered a `caching` field on the Messages API advisor tool and looked for its equivalent in Claude Managed Agents (beta).

The item can be closed with no change. Prompt caching on the advisor side is automatic in Managed Agents. The advisor, a model the primary thread consults mid-turn, is configured with exactly two fields, `type` and `model`, and has no `caching`, `max_uses` or `max_tokens`. In Python:

```python
agent = client.beta.agents.create(
    name="Simulation engineer",
    model="claude-sonnet-5-6",
    system="You build and tune simulation scenarios.",
    multiagent={
        "type": "multiagent_20261001",
        "advisor": {"type": "enabled", "model": "claude-opus-5-6"},
        "subagents": {"type": "disabled"},
        "workflows": {"type": "disabled"},
    },
)
```

Here `subagents` and `workflows`, both on by default, are disabled so that the agent works alone apart from its advisor.